**Q: I saw JupiterOne in the Claude marketplace. What is that connector for?**

The JupiterOne connector, listed in the Claude marketplace, lets you ask questions about your JupiterOne agentic security and IT asset graph in natural language. That graph is JupiterOne's map of your cloud resources, identities, devices and vulnerabilities, along with the relationships between them. Asking questions is one half of the connector's job. The other half is management: you can also handle your JupiterOne alerts, rules and dashboards in natural language. The listing sums it up this way: "Ask questions about your JupiterOne agentic security and it asset graph and manage alerts, rules, and dashboards — in natural language."